**Odd thing from February 2026: our Google Cloud pipeline kept answering with Claude Haiku 3.5 while a script calling Anthropic directly started failing. Why the mismatch?**

The retirement affected the platforms differently. On February 19, 2026, Anthropic retired Claude Haiku 3.5 (`claude-3-5-haiku-20241022`), and requests to it on the Claude API began returning an error. The model remained available on Amazon Bedrock and Google Cloud at that time. Your script used the Claude API and hit the error, while the pipeline ran on a platform where the model was still offered.

For the failing script, the recommended upgrade was Claude Haiku 4.5.